**Q: I'm a real estate agent who uses TurboOffice. Is there a way to handle my deals from inside Claude?**

Yes. Turbooffice is a plugin listed in the Claude marketplace for working your TurboOffice real estate deals from Claude. Its scope covers offers, contracts, documents and tasks, along with what each deal still needs. The plugin comes with a connector, also named Turbooffice, that connects to turbooffice.ai. The marketplace listing has an "Add to Claude" button for adding the plugin.